**I'd read that old Office formats get refused once a label is blocked. So a .doc attached to an incoming email is handled too, isn't it?**

Those are two different cases. In Claude for Excel, PowerPoint, and Word, Office 97-2003 files cannot be attached while your organization blocks at least one Microsoft Purview sensitivity label. Claude for Outlook treats email attachments differently: on an email that is not blocked, older `.doc`, `.xls`, and `.ppt` attachments are not checked for blocked labels. Outlook's attachment check covers PDFs and Office files in a current format. Label blocking is available on Enterprise plans, for members signed in with an account in their Claude organization.